**Q: I was under the impression that Zoom Phone's API only shows outbound calling restrictions for the account as a whole. Is that the limit?**

It isn't. According to the Classic OAuth Scopes reference in the Zoom plugin of Anthropic's knowledge-work-plugins repository, the classic scope `phone:read:admin` ("View all users' phone information") reads them at four levels: account, site, common area and user. Each level has an API for outbound calling countries and regions and another for exception rules, for example Get site level outbound calling countries and regions and List site level outbound calling exception rules. The scope also covers Get account policy details, Get group policy details and Get user policy details.